Suppose a Python function should answer an agent's custom tool calls from a self-hosted sandbox in Claude Managed Agents (beta). Write it as an async function, list it after the built-in toolset in the worker's `tools` factory, and call `.run()` on the `EnvironmentWorker`. The piece that makes the function a tool is the Python SDK decorator `@beta_async_tool`. The `/workspace` directory has to exist first.

```python
import asyncio
import os
from anthropic import AsyncAnthropic, beta_async_tool
from anthropic.lib.environments import EnvironmentWorker
from anthropic.lib.tools.agent_toolset import beta_agent_toolset_20260401


@beta_async_tool
async def get_order_status(order_id: str) -> str:
    """Look up an order in the internal fulfillment system by order ID."""
    # Runs on the worker host: call anything the sandbox can reach.
    return f"Order {order_id}: shipped"


async def main() -> None:
    environment_key = os.environ["ANTHROPIC_ENVIRONMENT_KEY"]
    environment_id = os.environ["ANTHROPIC_ENVIRONMENT_ID"]
    async with AsyncAnthropic(auth_token=environment_key) as client:
        await EnvironmentWorker(
            client,
            environment_id=environment_id,
            environment_key=environment_key,
            workdir="/workspace",
            tools=lambda env: [*beta_agent_toolset_20260401(env), get_order_status],
        ).run()


asyncio.run(main())
```